**A colleague told me that my stdio MCP server should print its log lines to stderr rather than stdout. Was she right?**

She was. When an MCP (Model Context Protocol) server runs over stdio, stdout carries the protocol itself, so log messages belong on stderr. In Node that means `console.error`. The minimal server in the TypeScript SDK v2 guide of the mcp-builder skill, in Anthropic's anthropics/skills repository, ends this way, where `createServer` is the function that builds the server:

```typescript
serveStdio(createServer);
console.error("example-mcp-server running on stdio"); // stderr: stdout carries the protocol
```

The message there is an ordinary startup notice rather than an error, and it still goes through `console.error` because that call writes to stderr.